Marking an item complete, sending, or saving doesn't have to go through a typed request to Claude, because the user can confirm and execute such actions in an app shown inside the chat. The same goes for sorting and filtering data, drilling into it, checking boxes, making selections, toggling settings, and collapsing or expanding sections of content. The live apps that accept this direct input come from Claude's interactive connectors, and which controls show up depends on what the connector's developer supports.